**What makes something show up as an "open question" in a Brand Voice discovery report?**

An open question appears when the discovery agent runs into ambiguity that it cannot resolve. The discover-brand skill of Tribe AI's Brand Voice plugin for Claude Cowork lists three kinds:

- **Conflicting documents**, for example a 2023 style guide versus a 2024 brand update.
- **Missing critical sections**, for example when no social media guidelines are found.
- **Inconsistent terminology** across platforms.

The discovery agent is the discover-brand agent, which searches a company's connected platforms for brand materials and returns a report. When Claude presents that report, it summarizes the open questions as items requiring team input.